The Anthropic Terraform provider (beta) writes a non-secret description of your organization resources into Terraform state. The description covers the layout of workspaces and service accounts, the federation issuers and rules, the identifiers of encryption keys, and, for OpenTelemetry destinations, the endpoint URLs and header names. None of these are secrets, yet state stores them as plain text and shows which service accounts can act in the organization.